Clinical and diagnostic procedures are excluded uses, and only de-identified slides are acceptable, when researchers predict spatial proteomics from H&E histology slides in Claude with Strand AI's models. Research is the sole permitted purpose. These restrictions are stated in the Claude marketplace listing for the Strand AI connector.